Circleback was being deployed organization-wide by companies at the time of Anthropic's case study on the meeting intelligence platform. Those companies used it to replace specialized tools that create information silos, where knowledge stays locked away from other teams. The case study says this adoption creates a shared source of truth that improves collaboration across departments.